Two teammates may save different values in a memory they share. One shared memory connector in the Claude marketplace decides such conflicts by standing: more standing wins. A tie is not decided that way, and instead it opens a dispute that is left for a person to settle. The connector that follows this rule is KoalaFix, built for software teams using more than one AI tool.